A production assistant checking a Word earnings report before it goes to the analyst notices that one table has no attribution and two charts have captions in different places. A checklist would settle it, and the earnings-analysis skill in the earnings-reviewer plugin (Anthropic's financial-services repository) supplies one in its formatting requirements.

Every table needs three things: a source line at the bottom, clear column headers, and shading on the header rows. Every chart needs a caption above it, a source line below it, and professional styling. The two chart labels take these forms:

```
Figure X - [Title]
Source: [Source]
```

Applying the rules, the assistant adds the missing line under the table and moves both captions above their charts. The rules cover all tables and all charts in the earnings update report.